**Q: returns-analysis in Valuation Reviewer: which variables does it flex?**

Five of them: entry multiple, leverage, exit multiple, growth, and hold period. The `returns-analysis` skill belongs to the Valuation Reviewer plugin in the Claude marketplace on claude.com, and it models returns across scenarios for those inputs. Its output is quick IRR/MOIC sensitivity tables for private equity (PE) deal evaluation. IRR is internal rate of return, MOIC is multiple on invested capital, and a sensitivity table shows how such results shift as the assumptions change. The plugin's listing names sizing up a deal as one occasion for using `returns-analysis`.